**Pull request description: share settings between the two Claude calls**

*Background.* Our scheduling script uses the Anthropic Python SDK and follows Ring 1 (single tool, single turn) of the "Build a tool-using agent" tutorial for the Claude API. It calls `client.messages.create` twice: once to get Claude's tool call, and once to return the tool's result. In that pattern both calls pass identical `model`, `max_tokens`, `tools` and `tool_choice` values, and `messages` is the only argument that changes.

*Change.* The four repeated arguments move into one dict. `tools` is the existing list that defines `create_calendar_event`, and `prompt` is the user's scheduling request.

```python
shared = {
    "model": "claude-opus-5-6",
    "max_tokens": 1024,
    "tools": tools,
    "tool_choice": {"type": "auto", "disable_parallel_tool_use": True},
}
user_message = {"role": "user", "content": prompt}

response = client.messages.create(**shared, messages=[user_message])
tool_use = next(block for block in response.content if block.type == "tool_use")
result = {"event_id": "evt_123", "status": "created"}

followup = client.messages.create(
    **shared,
    messages=[
        user_message,
        {"role": "assistant", "content": response.content},
        {
            "role": "user",
            "content": [
                {
                    "type": "tool_result",
                    "tool_use_id": tool_use.id,
                    "content": json.dumps(result),
                }
            ],
        },
    ],
)
```

*What stays the same.* The second `messages` list keeps three entries in a fixed order. The original request comes first. Claude's tool-calling response follows under the `assistant` role, so that Claude has the full history when it composes its answer. The last entry is a `user` message whose `content` array holds the `tool_result` block, with the result dict serialized by `json.dumps`.

*For reviewers.* `result` is still a hardcoded stand-in. A real system would call the calendar API at that line.